# How to allow sandboxed writes in Claude Code when your home directory is behind a symlink

Claude Code's Bash sandboxing limits where Claude's shell commands can write. If the path to your home directory passes through a symlink, sandboxed commands can't write to `~/` paths even when you have allowed them with `allowWrite`, `permissions.additionalDirectories`, or an `Edit` rule. From Claude Code v2.1.341 on, the CLI warns `Sandboxed commands can't write through your symlinked home folder`. Running `/status` in a CLI session lists the paths affected.

The fix is to leave your `~/` allow and deny entries in place and add each one's real path next to it. If an administrator manages your sandbox settings, ask them to make these changes. The order matters: deny entries come first, allowed paths second.

1. **Find the real path.** In your shell, run the command below. It prints something like `/data/you`.

   ```bash
   cd ~ && /bin/pwd -P
   ```

2. **Update the deny entries.** For every deny entry that matches an allowed path, contains one, or sits inside one, add its real path. Without this, the sandbox may not enforce the entry. Go through `denyRead`, `denyWrite`, `credentials.files`, and the `Read` and `Edit` deny rules in each settings file. A real path in a permission rule begins with `//`, as in `Read(//data/you/work/secrets/**)`.

3. **Update the allowed paths.** Add the real path of each allowed `~/` path. In `allowWrite`, `/data/you/work` goes beside `~/work`. For a permission rule, `Edit(//data/you/work/**)` goes beside `Edit(~/work/**)`. Repeat this for any `allowRead` entries inside those paths.